Kansas appears as browser-only in `STATES.md`, the state Medicaid policy checklist of the fraud-detection skill in Anthropic's `anthropics/healthcare` repository. Its KMAP portal holds 50 per-service fee-for-service (FFS) manuals, which sit behind a Kendo dropdown that maps a ContentID to a revision-suffixed PDF. The checklist describes the whole site as OAM-gated: a curl request does not reach the manuals and is instead redirected with a 302 to `obrar.cgi`.